At Beatriz's company, Claude Code gets its credentials through `apiKeyHelper`, and the keys that her infrastructure team hands out expire after ten minutes. Some developers quit and relaunch Claude Code to pick up a fresh one. She wants renewal to happen on a schedule that she chooses.

The environment variable `CLAUDE_CODE_API_KEY_HELPER_TTL_MS` sets the interval at which credentials are refreshed when `apiKeyHelper` is in use. The unit is milliseconds, so five minutes is `300000`:

```json
{
  "env": {
    "CLAUDE_CODE_API_KEY_HELPER_TTL_MS": "300000"
  }
}
```

Beatriz picks five minutes because it is shorter than the life of her keys. Under the `env` key of a `settings.json` file, the value applies every time `claude` runs, whereas a variable set in a shell lasts only for that terminal session.